Which config should the older server get: today's, or the copy from before the upgrade? A developer at a language-school billing service sees trouble with both. Today's has newer options, and the old copy predates a round of access cleanup.

For a self-hosted Claude Managed Agents rollback, start from the files that the old server had before the upgrade, because it can't start with a setting from a later release. Those files can give back access that was taken away later, so repeat four kinds of change in them:

- Replace `auth.issuers`, the sign-in issuers, with its current value.
- Remove any access that the new files don't allow, such as a group's role or an allowed host.
- Update each credential replaced during or after the upgrade.
- Turn on the egress gateway if it was turned on after the upgrade.